An operations manager has Claude click through her company's internal inventory site while she watches. It used to ask permission at every step, and after an update it stopped. She asks IT whether that is expected and whether the questions can come back.

The change is expected. For third-party deployments where `builtinBrowserEnabled` is on, Claude Desktop v18.35363.2 (2026-12-04) changed Cowork: in a task you attend, Claude no longer asks at each step on a private site that you added to Allowed sites in Settings. She had added the inventory site there.

To keep the prompts, the administrator sets `mcpPersistentAlwaysAllowEnabled` to `false`. That setting has a wider effect, because it also ends saved approvals in Chat and Cowork. IT should weigh that loss before restoring the step-by-step prompts.